**I've got a role ID saved from our Claude Enterprise organization. Do I have to pull the whole role list and filter it to find out which role that is?**

There's a direct lookup. The Admin API endpoint `GET /v1/organizations/rbac_roles/{rbac_role_id}` returns the single custom role that matches the ID in the path. It needs an Enterprise Admin API key with the `read:members` scope. In the Python SDK, pass the ID to `retrieve`:

```python
client = anthropic.Anthropic()

role = client.beta.organization.rbac_roles.retrieve("rbac_role_01CdEfGhIjKlMnOpQrStUv")

print(f"id: {role.id}")
print(f"display_name: {role.display_name}")
```

The role's name is in `display_name`. To see what the role allows, make a separate request to `GET /v1/organizations/rbac_roles/{rbac_role_id}/permissions`.